**Cache diagnostics (Claude API)**

Cache diagnostics is a feature of the Claude API that Anthropic announced on May 13, 2026, as a public beta. It applies when a request misses the prompt cache, an event called a cache miss. For such a request, the feature reports where the prompt diverged from the previous turn. Anthropic's changelog entry for the launch was titled "Cache diagnostics tells you why a prompt cache missed."